**How to Send an In-Memory Report to Claude for One Day (Java SDK)**

A nightly job builds a PDF in memory and needs Claude to read it during the following day. The Claude Files API handles this without a temporary file on disk. Use Anthropic's Java SDK 2.56.0 or later, and send no beta header.

1. **Pass the bytes directly.** `FileUploadParams.builder().file(...)` accepts a `byte[]`. It also accepts an `InputStream` or a `Path`, so the same builder works if the job later changes how it produces the report.
2. **Add a lifetime.** Call `expiresInSeconds` with a `long`. One day is `86400L`, which lies inside the permitted 3,600 to 7,776,000 seconds. The count begins at upload, and the value is fixed from then on.
3. **Build the document block.** A `DocumentBlockParam` is the message block for a document. Give its `fileSource(...)` method the `id()` of the `FileMetadata` that the upload returned.

```java
import com.anthropic.models.files.FileMetadata;
import com.anthropic.models.files.FileUploadParams;
import com.anthropic.models.messages.DocumentBlockParam;

// client: the SDK client; reportBytes: a byte[] holding the PDF
FileMetadata report = client.files().upload(
    FileUploadParams.builder()
        .file(reportBytes)
        .expiresInSeconds(86400L)
        .build());

DocumentBlockParam reportBlock = DocumentBlockParam.builder()
    .fileSource(report.id())
    .build();
```

4. **Use the block in time.** Send the messages that include `reportBlock` before the day is over, since a message that points at an expired file fails.

Setting `expiresInSeconds` doesn't amount to a guarantee of deletion. Consult File expiration in Anthropic's Files documentation before treating expiry as part of how data is handled.